An oral-history archive wants to send 650,000 words of interview transcripts to Claude in a single request. The developer's sizing script, written some time ago, assumes that a 1M-token context window holds about 750,000 words and reports that everything fits.

That ratio depends on the tokenizer, which turns text into tokens. On the current Claude tokenizer, introduced with Claude Opus 4.7, 1M tokens is roughly 555k words, or 2.5M Unicode characters. Models from before that tokenizer fit about 750k words in 1M tokens, and 200k tokens is roughly 150k words.

The 650,000 words therefore sit inside the estimate for a model that predates the current tokenizer but exceed it for a model on the current one, where the collection needs splitting. The script should carry a separate words-per-token estimate for each tokenizer and treat both as approximations.